A language-learning startup keeps one configuration file for every environment. Its developer uploads improved lesson-feedback instructions, tries them in the test environment, sees the old output, and realizes that testing is fixed to the release customers already use.

The instructions are an Agent Skill (a directory with `SKILL.md` and any bundled files) distributed through the Skills API on Claude Platform, and the recommended versioning strategy differs by environment. Development and testing should use the latest versions of a Skill, so that changes are validated before production promotion. Production should pin specific versions.

The developer splits the configuration in two. Test requests can omit `version`, because a request without it uses the latest version. Production requests keep `version` set to a specific value, since omitting it there would let an upload by anyone in the workspace change live agents immediately.